Header validation failure, in the Model Context Protocol (MCP) Streamable HTTP transport at revision 2026-07-28, covers several conditions under which a server rejects a request. They include:

- A required standard header is missing: `MCP-Protocol-Version`, `Mcp-Method` or `Mcp-Name`.
- A header value differs from the corresponding value in the request body.
- A header value contains invalid characters.

The server reports these failures with HTTP `400 Bad Request` and the JSON-RPC error `-32020` (`HeaderMismatch`).